Features that are still in beta on the Claude API, such as server-side refusal fallbacks, take a separate route through the Rust SDK. The call that sends the request gains one step, and the parameter types come from a different module. In the `anthropic` crate (a beta SDK, so a minor release can change its interface), that route is `client.beta().messages()` in place of `client.messages()`, and the module to import from is `anthropic::types::beta::messages`.

```rust
// ordinary request, types from anthropic::types::messages
let message = client.messages().create(params).await?;

// beta request, types from anthropic::types::beta::messages
let message = client.beta().messages().create(beta_params).await?;
```